Comparing what a team used Claude for most often with what it spent the most on takes a single view in a Claude Enterprise smart report. Usage by sessions and usage by spend are placed next to each other in the section named Workstreams, which each smart report includes and which presents the group's main uses of Claude.